**`processed_at` on confirmations in `events.list()` (Claude Managed Agents)**

`processed_at` determines whether a `user.tool_confirmation` counts when a client reads a Claude Managed Agents session's history through `events.list()`. A `user.tool_confirmation` is the event that answers a custom tool call marked `ask`. If the listed confirmation has a `processed_at`, count it. If it has none, don't treat it as a confirmation of the call, even though the event shows up in the list.